Event caterers use a PHP app whose agent checks stock across several wholesalers. A supplier check can take minutes, and the caterer often types "also add gluten-free rolls" in the meantime. The developer wants the agent to answer that message and move on to other parts of the order without waiting.

Async tools in Claude Managed Agents (beta) fit here: they let the agent keep working and respond to messages while its tool calls run. They are switched on when the session, an agent instance inside an environment, is created. The field is `async_tools` in the API and Python, `asyncTools` in PHP and Java, and `AsyncTools` in C# and Go, and its value is `{"type": "enabled"}`. One warning applies: async tools change how the client answers tool calls, so the developer should read "Async tools in Claude Managed Agents" before turning them on.